The access tier written in an Offering Approval decides how a constrained product is classified in the Anthropic Cyber Defender Program. A product that exposes a Program Model at Red Team Access or Specialized Access sits above Defense Access and is an Offensive Constrained Offering. Its provider receives extra, product-dependent requirements from Anthropic in writing ahead of the approval, and has to satisfy them and keep satisfying them. A product that makes the Program Model available at Defense Access is a Defensive Constrained Offering.